**Executive remarks as evidence inside the narrative**

So that management's remarks support the argument at the point where it is made, an earnings preview places them inside the running narrative instead of collecting them under a title of their own. Three or four important quotes from the latest earnings call are chosen and set as blockquotes, and a heading reading "Key Management Quotes" is ruled out. Claude receives this guideline from earnings-preview-single, a skill in the partner-built S&P Global plugin hosted in the anthropics/financial-services repository on GitHub.